**A pipeline that runs even when nothing changed**

Oleg's pipeline at an engineering firm reads the Claude Desktop configuration, builds a write body called `update.json`, and sends it on every merge. Many merges leave the file unedited. He worries that each run will bump the version number, so he has started writing a step that skips empty changes. He also added a second request after each write to see what was stored.

The Admin API already covers both concerns. When `update.json` is POSTed unedited to `https://api.anthropic.com/v1/organizations/desktop_config`, no new version is created. The `version` field, an integer that increases with every change, stays as it was.

A successful write also returns the stored document, so Oleg can save the response of the POST instead of reading again. The body still has to contain `config`, `status`, and `group_settings`, and `expected_version` makes the write fail with `409` if someone else changed the configuration first.